The skill named "api" is included in the StackHawk API plugin, which is listed in the Claude marketplace. According to the skill's description, it should be used when a user or an agent needs to query the StackHawk platform for security reporting, findings analysis, or app management. The description also gives trigger phrases for the skill, and two of them are "stackhawk api" and "security posture".